Five tools give Claude access to events and tasks in Fantastical for Mac. Three of them have names ending in the singular "CalendarItem": `createCalendarItem`, `deleteCalendarItem` and `modifyCalendarItem`. The remaining pair, `queryCalendars` and `queryCalendarItems`, have plural names that start with "query". Together these five make up the tool list shown for Fantastical, a plugin in the Claude marketplace whose stated purpose is to read events and tasks and to create, make basic edits to, and delete items.